**Telemetry is missing although the client saw success**

Telemetry can go missing from an observability backend even though the exporting client received only success responses. This happens when exports are relayed through a Claude apps gateway and one of its `telemetry.forward_to` destinations fails. The client is told the export succeeded either way, so the evidence is the warning in the gateway's log. The lost export isn't delivered later by the gateway, which doesn't buffer, retry, or store telemetry and drops whatever fails to reach a destination.